**Decision Guide: Which Databricks Connector Should Claude Use?**

Claude can connect to Databricks through several servers, and the right one depends on the kind of question being asked.

**The answer sits in tables, and the person does not want to write SQL.** Use the Genie Agent Server. Genie is Databricks's natural language interface: it converts a plain English question into SQL, relying on table and column metadata to interpret business terms. Asked "What was our revenue growth last quarter?", Claude has Genie build the query and run it. This server covers a single Genie Agent (the earlier name was Genie Space).

**The questions range across the whole workspace.** Look at the Databricks Genie connector in Claude's connectors directory. It links Claude to Databricks's Genie One MCP server, which answers questions across the workspace. Despite the similar name, it is separate from the Genie Agent Server.

**The answer is in documents whose wording varies.** Choose the AI Search Server. Its indexes (AI Search was formerly Vector Search) are built on the organization's documents and datasets and match on meaning rather than exact keywords. This suits customer feedback, contracts, technical documentation and research reports, where two authors may describe the same concept differently.

**The answer depends on a calculation the company has already coded.** Add the Functions Server, which gives Claude access to Unity Catalog functions for calculations, business logic and data transformations.

These choices are not exclusive. The Functions Server, AI Search Server and Genie Agent Server are each added to Claude as a separate connector, so a team that needs tables, documents and custom logic adds all three.